**Each request we send to the Claude API reuses a long cached manual plus a short question. Which of those tokens push us toward a ramp limit?**

Tokens read from the prompt cache (`cache_read_input_tokens`) don't count, so requests that hit the cached manual add nothing for that portion. The short uncached question counts (`input_tokens`), and so does the manual whenever it is written to the cache (`cache_creation_input_tokens`). Cache-aware input tokens per minute (ITPM) rate limits follow the same rule. A ramp limit caps how fast your organization's token usage on a model can grow, and it can apply to any model. Input tokens and output tokens are counted separately, so watch the growth of generated output as well.